**Q: Suppose a credential for our MCP tunnel leaks someday. Does Anthropic say anything about handling that, or about locking the thing down beforehand? I've only done the Helm install so far.**

Yes, both are addressed. Anthropic's security guidance for MCP tunnels on Claude Platform has three subjects: hardening, credential rotation and breach response. A leak points you to breach response and rotation, while hardening covers the lockdown you want in advance. The feature is in research preview and requires requesting access.

Know one rotation hazard early. If you deployed the Anthropic Helm chart without programmatic access (the Workload Identity Federation setup), clicking **Rotate token** in the Claude Console invalidates the current tunnel token immediately. Any pod that restarts with the old token cannot reconnect until the `mcp-tunnel-token` Secret is updated and the rollout completes.